To pick your own retry models for a refused Claude API request, name one, two or three of them in the order you want them tried. A fourth produces a 400 error. Each gets a single attempt. Duplicates aren't allowed, and neither is the model you requested, even under an alias that resolves to the same model. Your choices must come from the requested model's permitted fallback models. This is the list form of the `fallbacks` field in the server-side fallback beta (`server-side-fallback-2026-07-01`).